A farm cooperative's harvest-logging app calls the Claude API directly and relies on replies that match a plain JSON schema. The co-op plans to consolidate on one cloud provider, still undecided, and the developer fears having to fall back to prompt wording and retries.

The feature in use is structured outputs with a raw JSON schema, meaning a schema sent as plain JSON that Claude's response follows. It is stable, not beta, on each of these platforms:

- Claude API
- Claude Platform on AWS
- Amazon Bedrock
- Amazon Bedrock (bedrock-runtime)
- Claude Models on Google Cloud (Anthropic managed)
- Claude Models on Google Cloud (Google managed)
- Microsoft Foundry

A move to any platform on this list leaves the feature available. The app also has to use a model that supports it, such as `claude-opus-5-6` or `claude-sonnet-5-6`.